Sentry MCP is the Model Context Protocol (MCP) server that the claude-automation-recommender skill, part of the claude-code-setup plugin in anthropics/claude-plugins-official, lists as best for error tracking and debugging. Its reference file gives four cases for recommending it. The first is that Sentry is configured, shown by `@sentry/*` in the dependencies. The others are production debugging (investigating errors), error patterns (grouping similar issues) and release tracking (correlating deploys with errors).